Grace teaches a programming course and configures Claude Code for lab exercises. She has an LLM screen each submitted message for requests unrelated to the assignment, and she needs to tell students what they will see when a message is turned away.

Her screen is a prompt hook (`type: "prompt"`) on `UserPromptSubmit`. When the evaluating model returns `ok: false`, the turn ends and the model's reason appears as a warning line, for example from this response:

```json
{ "ok": false, "reason": "This request is unrelated to the assignment" }
```

Two other Claude Code events share this behavior: `PostToolBatch` and `UserPromptExpansion`, the event for slash command expansion. All three end the turn on `decision: "block"` regardless of the `continue` field. Grace can tell students that a rejected message ends that turn and that the warning line explains why.